`autoRefreshOnListChanged` is a per-server field in an MCP Inspector catalog, `false` by default. When enabled, the Inspector refreshes the tools, resources and prompts lists on `list_changed` rather than only flagging the indicator. `paginatedLists`, also `false` by default, fetches those lists one page at a time instead of aggregating every page on load. It affects the web client only, because the TUI (terminal client) always loads every list in full.

```json
{
  "type": "http",
  "url": "https://api.example.com/mcp",
  "autoRefreshOnListChanged": true,
  "paginatedLists": true
}
```